A stack trace for a broken tool won't appear in the tool result that Claude's beta tool runner builds, since that result carries only the error message. TypeScript, Java, Go, Ruby, C# and PHP developers have to capture it themselves: wrap the tool body, log the exception, then return or rethrow. Python developers get it automatically, because every unhandled tool exception is written in full to the standard `logging` module.